**An incomplete `tasks/input_response` in MCP SEP-2322**

`tasks/input_response` delivers a client's answers to a waiting task in the persistent, Tasks-based workflow of Model Context Protocol SEP-2322 (Multi Round-Trip Requests, Final, created 2026-02-03). If the call is well-formed but lacks required information, the server still acknowledges it with a `JSONRPCResultResponse` like the one below. It does not proceed, and the status stays `input_required`. The next `tasks/result` call returns a new input request for the same information. The current specification is authoritative.

```json
{
  "id": 4,
  "jsonrpc": "2.0",
  "result": {
    "_meta": {
      "io.modelcontextprotocol/related-task": {
        "taskId": "echo_dc792e24-01b5-4c0a-abcb-0559848ca3c5"
      }
    }
  }
}
```